Denying a path in the Enterprise Admin Console doesn't always keep Claude Code's sandboxed commands from reading it. On Linux, the folder covered by an `Edit` allow rule on the computer stays readable when the console's `sandbox.filesystem.denyRead` lists that folder or one that contains it. More generally, a console denial doesn't block any path that the computer's managed settings list in `sandbox.filesystem.allowRead`, which carries over after a developer signs in.